**Q: When the Zoom Video SDK for Windows hands me a raw video frame, I get one buffer holding the whole image, correct?**

Not quite. A frame is a `YUVRawDataI420`, a video frame in YUV420 (I420) format, and it exposes three planes through three methods. The Zoom plugin's Windows API reference (partner-built, in `anthropics/knowledge-work-plugins`) lists `GetYBuffer()` for the luminance plane and `GetUBuffer()` and `GetVBuffer()` for the chrominance planes, all returning `char*`. Frame size comes from `GetStreamWidth()` and `GetStreamHeight()`. `GetRotation()` returns 0, 90, 180 or 270, and those three values are `unsigned int`. The frame timestamp comes from `GetTimeStamp()` as an `unsigned long long`. Reference counting is handled by `CanAddRef()`, `AddRef()` and `Release()`.